**What's the catch with putting Claude Fable 5.2 in charge of other models?**

Cost is the thing to watch. The arrangement itself has a good record: early testers had good results with Claude Fable 5.2 acting as planner and orchestrator for other models. Delegating to subagents can also speed up work that runs well in parallel.

Those subagents, however, can account for a large part of a session's cost. Before you commit to the design, look up which model your subagents use by default. If Claude Fable 5.2 then starts more subagents than your tasks need, review any lines in your system prompt, skills or agent files that tell it to delegate.